**Decision guide: Admin or Owner on a Claude Team or Enterprise plan?**

When a colleague needs more than the User role, the choice is often between Admin and Owner, two of the four built-in roles. The fourth, Primary Owner, holds every permission mentioned on this page. Match the role to the work the person will do.

**Admin is enough if the person will:**
- invite new members;
- remove members or cancel invitations;
- feature or remove artifacts on Explore (beta).

Users can do none of these, while Owners can do all of them.

**Owner is needed if the person will:**
- invite or remove Admins and Owners, or modify anyone's role;
- view or pay invoices, add or modify billing methods, or provision new seats;
- enable native integrations, custom integrations or capabilities;
- enable public projects or project sharing, or turn on the new version of projects (beta);
- turn Explore (beta) on or off, or view Explore usage.

**Boundaries that are easy to miss**

Inviting and provisioning are separate permissions. An Admin can invite a new member but cannot provision a new seat, because seats fall under billing.

Membership management is also split by who is affected. An Admin handles ordinary invitations and removals, but bringing in another Admin, or promoting a User, takes an Owner or the Primary Owner.

Explore follows a similar division. An Admin can choose which artifacts are featured or removed, yet cannot switch Explore on or off and cannot see its usage.